**How to Build an Assumption Analysis Table with the Bio-Research Plugin**

The Risk Assessment and Assumption Analysis skill, part of scientific-problem-selection in Anthropic's Bio-Research plugin, directs Claude through three phases that end in a scored table of a research project's assumptions.

**Step 1: Describe the project (Phase 1, 10-15 minutes).** Supply the biological question, the technical approach and what is novel, all carried over from Skill 1. State how long the project should take and your role, such as graduate student, postdoc, PI or startup founder. Say what keeps you up at night and which assumption is scariest.

**Step 2: List every assumption (Phase 2).** Cover the project from inception through conclusion. Sort each item as Type A, an assumption about biological reality, or Type B, an assumption about technical capability. Claude is instructed to ask:

1. What must be true about the biology for this to work?
2. What must the technology be able to do?
3. What about the experimental design—what assumptions are built in?
4. What about the analysis—can it deliver what's needed?
5. If everything works, can the findings be validated?
6. Will the findings be interpretable and meaningful?

**Step 3: Score each assumption twice (Phase 3).** Record Time to Test, the number of months before you will know whether the assumption is valid. Then assign a Risk Level:

| Level | Meaning | Confidence |
|---|---|---|
| 1 | Very likely to be true or work | >90% |
| 2 | Likely | 70-90% |
| 3 | Uncertain | 40-70% |
| 4 | Unlikely | 10-40% |
| 5 | Very unlikely | <10% |

A higher level means lower confidence that the assumption holds.